The scheduling software at a chain of veterinary clinics has no programmatic interface, so a developer lets Claude drive it on screen to rebook appointments. The automation declares a `tools` entry of type `computer_20251124` and has worked on Claude Fable 5 with that tool's beta header. After the upgrade to `claude-fable-5-2`, the deployment on the Claude API fails with a 400 error, while a second deployment on Amazon Bedrock keeps running.

The split is expected. Claude Fable 5.2 rejects `computer_20251124` on every platform except Amazon Bedrock. Computer use, the feature that lets Claude operate a desktop, is declared on Claude Fable 5.2 through the computer use toolset. In the failing deployment, the developer takes the old entry out of `tools` and declares `computer_toolset_20260801` in its place.